**`--type binary`, `--p1` and `--p2`**

`--type binary` selects the binary-endpoint calculation in `scripts/sample_size_calculator.py`, the script used by the clinical-trial-protocol skill in Anthropic's life-sciences repository. A binary endpoint is a proportion, success rate or response rate. In this mode `--p1` takes the proportion expected in the control group and `--p2` takes the proportion expected in the treatment group. The remaining flags set alpha, power, dropout, the superiority design and the output path.

```bash
python scripts/sample_size_calculator.py \
  --type binary \
  --p1 [control proportion] \
  --p2 [treatment proportion] \
  --alpha [user provided or 0.05] \
  --power [user provided or 0.80] \
  --dropout [user provided or 0.15] \
  --design superiority \
  --output waypoints/02_sample_size_calculation.json
```